Once a Claude Code plugin reaches 15+ commands, has clear functional categories, or needs different permission levels, separate directories per command type become the suggested layout. Grouping this way organizes commands by purpose, makes them easier to maintain, and means access can be restricted directory by directory. The `component-patterns.md` reference in the plugin-structure skill of Anthropic's plugin-dev plugin calls this pattern the categorized structure.